Three labels classify monitor proposals in an oncall handoff. Coverage means a human noticed something that no rule watched, late means the rule fired long after onset, and noise means it fired repeatedly and was ignored. This taxonomy is shared with the postmortem skill, which applies it to detection gaps. A monitor that kept firing with nothing actionable gets no separate section; its proposal (tune to a stated value, re-route, convert to a ticket, or delete) goes in the alerts table's verdict column. The rule is part of the `oncall-handoff` template in Anthropic's claude-tag-oncall plugin.